Agent Skills, folders of instructions, scripts, and resources for Claude, connect to the Messages API by way of the code execution tool, and they run inside the code execution environment. Two requirements follow for any request that uses them: the code execution tool must be listed in `tools`, and the chosen model must support that tool. In the Python SDK, the `tools` argument looks like this:

```python
tools=[{"type": "code_execution_20250825", "name": "code_execution"}]
```